**New here. When `axt-verify` calls an event "Verified", what exactly has been proven, and what else is in the report?**

Verified means that `axt-verify` rebuilt a leaf (the event's entry in the log) from the event as it was served to you, and that this leaf is committed at the event's index in the signed Access Transparency transparency log, which is in beta.

The report lists your origin string, the tree size and root hash of the checkpoint that was verified, the tree size from which the append-only check began, and a count of events per outcome. The four outcomes are Verified, Pending, Not logged and Failed. Passing `--json` produces the same report with one JSON object on each line.